**Q: We're shipping an agent that does hour-long refactors through the Claude API. How large should the output cap be, and what do we do if it's hit?**

For agentic work, set `max_tokens`, the cap on one response's length, to 64,000. If losing a single attempt to truncation would be costly, as it could be with a long refactor, go to 128,000, which is the maximum.

Two practices go with caps that size. Stream the responses. And when a response ends with `stop_reason: max_tokens`, count it as a failure rather than accepting the partial output.

A generous cap isn't charged as such, because billing covers the tokens actually generated. To lower spend, reduce effort, which the model can see, unlike the cap.